Approving every tool call by hand is slow, but the riskiest tool may still deserve a person's sign-off. Claude Managed Agents (beta) allows that split within one toolset: `bash` pauses for approval, and the server evaluates calls to the remaining tools. The arrangement is an `auto` toolset default plus an `always_ask` override, defined here in Python and passed as `tools` to `client.beta.agents.create(...)`.

```python
tools = [
    {
        "type": "agent_toolset_20260401",
        "default_config": {"permission_policy": {"type": "auto"}},
        "configs": [{"name": "bash", "permission_policy": {"type": "always_ask"}}],
    },
]
```